**Cutting the bill and wait time on a handbook bot**

*Every question to our Claude API bot ships the same long onboarding handbook as a `search_result` block. It feels wasteful and slow. Is there anything built in for this?*

Yes, prompt caching works with search results. Add `"cache_control": {"type": "ephemeral"}` to the `search_result` block, and it is cached for reuse across requests, which reduces cost and latency when requests repeat. The block can keep `"citations": {"enabled": true}` alongside it, so answers still cite the handbook. Prompt caching's minimum cacheable lengths and other requirements apply. When you estimate savings, use the rate for your model, because the price of a cache read differs by model.